**Q: I'm writing my first Claude Code hook for tasks. What information about the task does my script actually get, and can I count on all of it being there?**

`TaskCreated` and `TaskCompleted` hooks in Claude Code receive the common input fields, such as `session_id` and `cwd`, plus task-specific ones. `task_id` is the task's identifier and `task_subject` is its title. Two more are optional: `task_description` holds the detailed description, and `teammate_name` names the teammate creating or completing the task. Either of those may be absent, so write your script to handle a missing value.

The task-related part of an input looks like this:

```json
{
  "hook_event_name": "TaskCreated",
  "task_id": "1",
  "task_subject": "Implement user authentication",
  "task_description": "Add login and signup endpoints",
  "teammate_name": "implementer"
}
```